Programmatic tool calling, the Claude Platform feature in which Claude calls your tools from code running in a code execution container, is not available in Managed Agents. The API that offers it is the Messages API, on supported models. A developer who plans to rely on programmatic tool calling should therefore design the integration around Messages API requests and not around Managed Agents.